Three teams at a media group use Claude in three different ways: an API-driven caption writer, a company-wide Claude Enterprise account, and a newsroom tool bought through Google Cloud. A developer has to list who may connect the group's own encryption key in each case.

The task is setting up customer-managed encryption keys (CMEK) with Google Cloud KMS, and the required role depends on the product.

* **Claude Platform:** Organization Admin.
* **Claude Enterprise:** Owner or Primary Owner.
* **Claude Models on Google Cloud (Anthropic managed):** the `roles/claude.admin` IAM role, which replaces Organization Admin.

For the newsroom tool on Claude Models on Google Cloud (Anthropic managed), the Claude Platform prerequisites apply, such as having a workspace that retains data. The prerequisites that name no product apply too, such as having CMEK turned on for the organization. That administrator opens the Claude Console from Google Cloud.